# Postmortem exercise: two successful requests that lost their reasoning

This practice scenario concerns a research assistant built on the Messages API with `claude-fable-5-2`. The app stores each conversation, including its thinking blocks (the content that carries the model's reasoning), and sends it back on later turns.

**Event one: replay from a second account.** An engineer copied stored conversations into a test harness that runs under a different, unlinked account. Every request succeeded. None of the earlier reasoning reached the model, though. Thinking blocks from Claude Fable 5.2 and Claude Mythos 5.2 are usable only by the account that produced them or an account linked to it, and the API removes them without failing the request when any other account sends them.

*Detection that was missing:* the beta header `thinking-binding-controls-2026-08-01`. With it, on the Claude API and on Claude Models on Google Cloud (Google managed), the response has an entry in `input_transformations` for every dropped block, marked as follows:

```text
reason: "organization_binding_mismatch"
```

**Event two: a rollback.** During an unrelated investigation, the team changed the model name for conversations already in progress:

```python
model = "claude-fable-5-2"  # Before the rollback
model = "claude-fable-5-1"  # After the rollback
```

Again no error appeared. A switch from Claude Fable 5.2 back to Claude Fable 5.1 is one of the model switches that drop the conversation's reasoning silently.

**Actions.**

1. Replay Claude Fable 5.2 conversations from the producing account or a linked one.
2. Send the beta header on the two platforms named above, and log `input_transformations`.
3. Before moving a live conversation to or from Claude Fable 5.2 or Claude Mythos 5.2, check whether that particular switch keeps the reasoning.